**Choosing authentication for a product you ship**

A third-party developer building an agent on the Claude Agent SDK might consider letting users sign in with claude.ai or draw on claude.ai rate limits. Anthropic does not allow either in third-party products, and the only exception is a developer who was approved beforehand. The route to take in place of those is API key authentication.